How much fits in one bulk submission? A wine merchant's developer needs the answer before sending 250,000 customer tasting notes to Claude for flavor tagging, some of them with a photo of the label attached.

Claude Platform's Message Batches API, which runs Messages API requests asynchronously at 50% of standard prices, puts two ceilings on a single batch: up to 100,000 requests, or 256 MB. By count alone, 250,000 notes need at least three batches, for example 100,000, 100,000 and 50,000. The notes with photos make each request larger, so a batch of them could reach 256 MB well before it reaches 100,000 requests. The code that splits the work should therefore track both the number of requests and the total size, and start a new batch before either limit would be passed.